`builtinToolPolicy` decides what happens when a shell command gets no verdict from the inference provider's review in Manual mode, in the Claude tab of Claude Desktop on 3P (19.39161.1 or later). By default the command runs, but Claude can refuse it if the request's content prevented the review, for example because the request was too long. With `Bash` set to `"ask"`, Claude asks the user first.